Maximum session length is a Claude for Government limit that an agency or organization can set in addition to the idle timeout, which ends inactive sessions. A session that reaches the maximum length expires even if the user has been active throughout, and the browser tab or application asks for a new sign-in. Sessions that expire under either limit are removed automatically from the **Sessions** tab in the web portal.